**Q: Why does a legal compliance tracker worry about spreadsheet cells that start with an equals sign?**

A: The concern is formula injection, where text placed in a cell gets executed as a formula. The entity-compliance skill, part of the corporate-legal plugin in Anthropic's claude-for-legal repository, tells Claude to neutralize formula injection before writing any cell in Excel, Sheets or CSV output.

The skill regards counterparty-sourced text as attacker-controlled, and it lists contract quotes, party names, registered agent data and CLM exports as examples. The equals sign is only one trigger. According to the skill, a cell starting with `=`, `+`, `-`, `@` or certain whitespace characters, such as a tab or line break, will be interpreted as a formula or break the row structure.